**Matching a beta value to the shape of `fallbacks`**

Which beta a Claude API refusal-fallback request needs depends on how `fallbacks` (the server-side parameter that retries a refused request on another model) is written. A list of models, as in this Python SDK argument, has two valid choices:

```python
fallbacks=[{"model": "claude-opus-4-8"}]
```

It accepts `server-side-fallback-2026-06-01` as well as `server-side-fallback-2026-07-01`. Passing the single string `"default"` instead of a list narrows the choice to `server-side-fallback-2026-07-01`, which is thus the one value that covers both shapes. A 400 error comes back for a `server-side-fallback-*` value that is neither of these two.